The `compaction_` error codes of the Claude API's token counting endpoint, `POST /v1/messages/count_tokens`, appear as values of `error.details.error_code` in the response body. Six of them come with HTTP status 400:

- `compaction_block_ambiguous`
- `compaction_block_misplaced`
- `compaction_content_mismatch`
- `compaction_nothing_to_summarize`
- `compaction_signature_invalid`
- `compaction_tool_changes_mismatch`

A seventh code, `compaction_unavailable`, is the exception, because it is returned with HTTP status 529.